**Cost optimization strategies for the Claude API**

Prompt caching, model choice and token counting are three strategies for controlling Claude API costs. Prompt caching makes repeated context, such as a large system prompt, cheaper after the first request. Model choice matches price to task: `claude-opus-5-6` for most work, `claude-sonnet-5-6` for high-volume production workloads, and `claude-haiku-5-5` only for simple, speed-critical tasks. Token counting, done in the Python SDK with `client.messages.count_tokens()`, gives the input size before a request is sent so that its cost can be estimated.